# How to fetch one spend limit from the Claude API

A spend limit in the Claude API's organization endpoints is a configured cap on metered spend that applies to one scope and one period. When you already hold the ID of a limit and want to read its configuration, call Get Spend Limit, which belongs to the beta organization API.

**1. Build the URL.** The route is `GET /v1/organizations/spend_limits/{spend_limit_id}`. Its only path parameter is `spend_limit_id`, a string, and you fill it with the ID of the spend limit you want. The steps below assume that ID is stored in the shell variable `SPEND_LIMIT_ID`.

**2. Add the credential.** Send your key in the `Authorization` header as a Bearer token. Here it comes from the variable `ANTHROPIC_API_KEY`.

**3. Decide whether to send a version.** Get Spend Limit accepts an `anthropic-version` header whose value is a string. The header is optional on this endpoint, so a request may omit it. The command below includes it with the value `2026-10-21`.

**4. Run the request.**

```bash
curl https://api.anthropic.com/v1/organizations/spend_limits/$SPEND_LIMIT_ID \
    -H 'anthropic-version: 2026-10-21' \
    -H "Authorization: Bearer $ANTHROPIC_API_KEY"
```

The quoting differs between the two headers for a shell reason. The version header is a fixed string and sits in single quotes, while the `Authorization` header needs double quotes so that the shell substitutes the key.

On success the call returns the one spend limit that matches the ID, as a `BetaSpendLimit` object.